**If I tell Claude to remember something in one Slack channel, will it know that in the others?**

Channel memory in Claude Tag is kept per channel, so each channel has its own entries. Channel memory consists of the facts Claude retains while working in a channel. It includes facts that you told Claude to remember and notes that Claude writes itself.

Information can travel between channels through a second kind of entry called workspace notes. From a public channel, Claude can save workspace notes, and it reads those notes in every channel in the workspace. A fact saved as a workspace note is therefore available across channels, while a channel memory entry belongs to the channel where it was kept.